Tomás has just been voted in to help run the next Model Context Protocol (MCP) specification release as the junior of two coordinators. He is a Maintainer, not a Core Maintainer, and he expects to pass requests through colleagues whenever he needs a repository or wants to know what a meeting decided.

That workaround is unnecessary under SEP-3398, the MCP release cycle proposal accepted 2026-10-14. Each release has a primary and a secondary release manager, and Core Maintainers give both of them the access their duties need. This includes repositories, release tooling, the review queue for SEP proposals and communication channels. Core Maintainers also invite both managers to all Core Maintainer meetings. As secondary, Tomás gets this access and these invitations from the Core Maintainers just as the primary does.